Drivers for a snowplow dispatch service send in messy text updates, and a small Go daemon on AWS should have Claude condense them. The daemon's author needs to know how to construct the client and pull words out of the response.

Go support for Claude in Amazon Bedrock on the `bedrock-mantle` endpoint lives in the SDK's `bedrock` package:

```bash
go get github.com/anthropics/anthropic-sdk-go/v2/bedrock
```

Its constructor, `bedrock.NewMantleClient`, hands back two values, a client and an error, so the error is checked first:

```go
client, err := bedrock.NewMantleClient(
	context.Background(),
	bedrock.MantleClientConfig{AWSRegion: "us-east-1"},
)
if err != nil {
	panic(err)
}

message, err := client.Messages.New(context.Background(), anthropic.MessageNewParams{
	Model:     "anthropic.claude-opus-5-5",
	MaxTokens: 1024,
	Messages: []anthropic.MessageParam{
		anthropic.NewUserMessage(anthropic.NewTextBlock("Summarize: Elm St done, low on salt.")),
	},
})
if err != nil {
	panic(err)
}

for _, block := range message.Content {
	if textBlock, ok := block.AsAny().(anthropic.TextBlock); ok {
		fmt.Println(textBlock.Text)
		break
	}
}
```

The `anthropic` identifier comes from importing `github.com/anthropics/anthropic-sdk-go/v2`. The type assertion `block.AsAny().(anthropic.TextBlock)` succeeds for text blocks.